**My understanding is that `/onboarding` in Anthropic's HR plugin only wants a name and a job title from me. Is that the whole list?**

No, it asks for five things. The argument hint for the command mentions only `<new hire name and role>`, but the skill's "What I Need From You" list is longer: the new hire's name (who's starting), the role (what position), the team they are joining, the start date, and the manager. The `/onboarding` skill is part of the `human-resources` plugin in Anthropic's anthropics/knowledge-work-plugins repository, and these same five details appear at the top of the onboarding plan it produces, so have all of them ready.